**Workspace list is empty after archiving a service account**

*Q: We archived a service account last week, and I wanted to check which workspaces it had been in. The list comes back empty. I assumed the memberships would still show up. Am I calling it wrong?*

Your call is probably fine. The Claude API's List Workspaces For Service Account endpoint (`GET /v1/organizations/service_accounts/{service_account_id}/workspaces`) returns memberships only while the service account is active. For an archived service account, a request without a `page` cursor returns an empty list. A request that includes a `page` cursor behaves differently: archiving makes the cursor stop matching, so you get a 400 invalid-request error. This endpoint therefore can't show you the workspaces of an account that has already been archived.